Reading through a saved Messages API transcript doesn't reveal everything it holds. Part of the transcript may be Claude's reasoning in encrypted form, and private information can sit inside that reasoning where a reviewer can't see it. A transcript whose visible messages look clean may therefore still carry private details. The encrypted parts in question are thinking blocks, which API users send back with each exchange in a multi-turn conversation.